A custom data retention period that covers chats also applies to current members' memory in a Claude Team or Enterprise organization, while the new unified Claude experience is on for that organization. Project memory, the memory belonging to a project, is excepted. It is deleted when the project is deleted, including when that happens under a data retention period that covers projects.